"Combinations by configurations" is a report heading specific to the measured latency search, which weighs many changes to a Claude API workload on an eval. A combination is a set of changes switched on together, and a configuration is one mix of model, effort and thinking. Three things are recorded there: what the first pass dropped, the number on which it was dropped, and what was left out. It is one of two additions to the standard skeleton, the other being "the rules written beforehand".